**An accountant on our team occasionally helps with proposals. Should the finance group's set of Agent Skills include the sales ones as well, just in case?**

Leave them out of the finance set. Grouping Agent Skills by organizational role produces what is called a role-based bundle, and a bundle should contain only the Skills relevant to that role's daily workflows. Occasional proposal work isn't part of finance's daily routine.

The point of bundling is to keep each user's active Skill set focused. Every loaded Skill's name and description competes for attention in the system prompt, so extra Skills make it harder to select the right one reliably. API requests also support a maximum of 20 Skills each.